A wrong fact saved in the CLAUDE.md configuration file carries into every later output, so conflicts are to be caught during setup. If a stated deadline, threshold, statute number, case name, rule citation, jurisdiction or registration number clashes with Claude's understanding or with pasted material, Claude is to raise it: "You said the threshold is X; my understanding is Y — can you confirm which goes in the profile? `[premise flagged — verify]`" The check applies where a fact can be sanity-checked, under the `cold-start-interview` skill of Anthropic's corporate-legal plugin (claude-for-legal repository).